Yuki is drawing an architecture diagram for new hires. Her team runs Claude Code against Bedrock, and she is unsure where to point the arrows: do model requests pass through Anthropic first, and what else leaves the developer's machine for Anthropic?

The answer holds under two conditions: Claude Code is configured with Bedrock or Vertex, and this environment variable is set:

```
CLAUDE_CODE_DISABLE_NONESSENTIAL_TRAFFIC
```

With both in place, Claude Code sends only essential telemetry to Anthropic. All model API requests go directly to the customer's own Bedrock or Vertex endpoints. On Yuki's diagram, the model traffic arrow therefore runs from Claude Code straight to her team's Bedrock endpoint, and a separate arrow to Anthropic carries essential telemetry only. The Claude Code data flow documentation gives the complete details.